Marcus owns a food truck and answers most messages on his phone with one thumb. He tends to say yes as soon as he sees a question mark, and he worries about agreeing to pay vendors before he has noticed how much is involved.

For vendor bills, the ap-processor skill in Anthropic's Small Business plugin sets the order of the message. Its Payment Run reference tells Claude: "State the total before the question, not after." The reasoning is that the dollar amount is what the owner is actually deciding.

The skill's made-up worked example shows the pattern: "That's USD 22,140 out on Thursday, leaving USD 31,400 against an USD 18,900 payroll on the 15th. Send it?" The amount comes first and the request for approval comes last. A proposal written this way puts the total in front of Marcus before he reaches the part he is meant to answer.